**Q: Model name starts with claude-3. Which type and name for the text editor tool?**

In the Claude Academy course "Building with the Claude API", models whose names start with `claude-3` use this schema stub, shown in Python:

```python
{
    "type": "text_editor_20250124",
    "name": "str_replace_editor",
}
```

The stub is the short definition that you include in your request, and Claude expands it into the full text editor tool specification. Models with other names get different values in the course, so this pair applies only to the `claude-3` prefix. To confirm the version string for your exact model, see the full list at https://platform.claude.com/docs/en/agents-and-tools/tool-use/text-editor-tool.